# Worked Example: One Claude Code Subagent Resumes Another

A developer works in an interactive Claude Code terminal session with two named custom subagents. `test-runner` ran the test suite earlier and completed. `fixer` is now repairing a failing module, and its tools include `SendMessage`, the tool that agents use to message one another.

**Step 1: `fixer` asks for a rerun.** It sends `test-runner` a message. A completed subagent that receives such a message can resume in the background, and no new `Agent` invocation is needed. Had Claude stopped `test-runner` with the `TaskStop` tool, a message could still resume it once the stopped run had exited.

**Step 2: `test-runner` continues with its memory intact.** Its earlier tool calls, their results and its reasoning are all present, along with anything its own background subagents delivered during the first run. On versions older than v2.1.304, messaging or resuming a subagent right after it finished carried the risk that it forgot its most recent work.

**Step 3: the result returns to `fixer`.** Because this is an interactive terminal session, `test-runner` reports to the subagent that resumed it, and `fixer` waits for that report before finishing. Messaging upward behaves differently: when a subagent messages an agent it reports to, such as its launcher, Claude Code resumes that agent without redirecting its results.

**Step 4: Claude changes the plan.** Claude, which launched `fixer`, tells it mid-task to leave the configuration files alone. `fixer` takes this as normal direction and follows it within its own permission settings.

**Step 5: a permission prompt appears.** No agent's message counts as the developer's approval, so the prompt remains for the developer to answer.